**`references/api.md` in the hubspot-api skill**

`hubspot/skills/hubspot-api/references/api.md` is the HubSpot CRM API endpoint reference of the hubspot-api skill, which belongs to the hubspot plugin in Anthropic's claude-tag-plugins GitHub repository. The file lists endpoints together with their parameters and request bodies. Request setup is not covered there: the bearer header and the `hsapi()` helper are described in the skill's `SKILL.md`. The reference also carries a warning about versions, which says that `v3`/`v4` path forms and date-based path forms should not be mixed in one workflow.